A media company keeps its infrastructure in Google Cloud, and its IT lead wants Claude Desktop to use the Anthropic-managed Claude offering there. He manages a third-party (3P) deployment and has a project ID and a workspace ID at hand.

The matching option is Claude Models on Google Cloud (Anthropic managed), which Claude Desktop v19.9903.0 (2026-12-10) added as an inference provider, the service that runs the model, for 3P deployments. The setup uses three settings:

- `inferenceProvider`, set to `anthropicGoogleCloud`
- `inferenceAnthropicGoogleCloudProjectId`, for the project ID
- `inferenceAnthropicGoogleCloudWorkspaceId`, for the workspace ID

He enters `anthropicGoogleCloud` as the provider and supplies both IDs. Version 19.28495.1 (2026-12-15) later added this provider in the Admin Console and added Google sign-in for it.